# How to List a Claude Tag Bundle's Credentials with curl

These steps call List Bundle Credentials, a beta Claude Tag organization endpoint of the Claude API that shows the credentials held by a Bundle.

**1. Set the Bundle ID.** Put the Bundle's identifier in `BUNDLE_ID`. It fills the `bundle_id` path parameter, a string that begins with `capp_`.

**2. Send the request.**

```bash
curl https://api.anthropic.com/v1/organizations/claude_tag/bundles/$BUNDLE_ID/credentials \
    -H 'anthropic-version: 2026-10-21' \
    -H 'anthropic-beta: experimental-claude-tag-2026-10-21' \
    -H "Authorization: Bearer $ANTHROPIC_API_KEY"
```

The endpoint defines two optional headers: `anthropic-version`, a string, and `anthropic-beta`, an array of AnthropicBeta values. The call above sends `2026-10-21` for the first and `experimental-claude-tag-2026-10-21` for the second. The API key goes in the `Authorization` header as a bearer token.

**3. Choose a page size if 20 is not what you want.** With no `limit` query parameter, each page holds up to 20 items. Any number from 1 to 100 is allowed:

```bash
curl "https://api.anthropic.com/v1/organizations/claude_tag/bundles/$BUNDLE_ID/credentials?limit=50" \
    -H 'anthropic-version: 2026-10-21' \
    -H 'anthropic-beta: experimental-claude-tag-2026-10-21' \
    -H "Authorization: Bearer $ANTHROPIC_API_KEY"
```

**4. Fetch the remaining pages.** Look at `next_page` in the response. When it holds a string, repeat the request with that string as the `page` query parameter. The value is an opaque cursor, so copy it exactly as it came back and do not try to interpret it. When `next_page` is null, you have reached the last page and can stop.